**Worked example: tracing one question through a LlamaIndex router**

This walkthrough follows a single query through the Python code of the Claude Cookbook notebook "RouterQuery engine" (March 1, 2024), whose LLM setting is Claude Opus 5.5 (`claude-opus-5-5`). The text is Paul Graham's essay "What I Worked On", read from the local folder `data/paul_graham` by `SimpleDirectoryReader`.

```python
from llama_index.core import SimpleDirectoryReader, SummaryIndex, VectorStoreIndex
from llama_index.core.tools.query_engine import QueryEngineTool
from llama_index.core.query_engine.router_query_engine import RouterQueryEngine
from llama_index.core.selectors.llm_selectors import LLMSingleSelector

documents = SimpleDirectoryReader("data/paul_graham").load_data()
summary_query_engine = SummaryIndex.from_documents(documents).as_query_engine(
    response_mode="tree_summarize",
    use_async=True,
)
vector_query_engine = VectorStoreIndex.from_documents(documents).as_query_engine()

summary_tool = QueryEngineTool.from_defaults(
    query_engine=summary_query_engine,
    description="Useful for summarization questions related to Paul Graham essay on What I Worked On.",
)
vector_tool = QueryEngineTool.from_defaults(
    query_engine=vector_query_engine,
    description="Useful for retrieving specific context from Paul Graham essay on What I Worked On.",
)

query_engine = RouterQueryEngine(
    selector=LLMSingleSelector.from_defaults(),
    query_engine_tools=[summary_tool, vector_tool],
)

response = query_engine.query("What did Paul Graham do growing up?")
print(response.response)
```

A `QueryEngineTool` pairs an engine with a `description` of its purpose. `RouterQueryEngine` receives both tools through `query_engine_tools`, with `LLMSingleSelector.from_defaults()` as its `selector`. The summary tool comes first in the list and is engine 0, and the vector tool is engine 1.

With the root logger at `logging.INFO` and a `StreamHandler` on `sys.stdout`, the notebook's recorded output for this question has three entries:

1. A POST to `https://api.anthropic.com/v1/messages`.
2. "Selecting query engine 1", with the reason that the question asks about specific details of Paul Graham's life that a summary might not include.
3. A second POST to the same URL.

The answer text is then available as `response.response`. Asking "What is the summary of the document?" instead logged "Selecting query engine 0", and that reasoning cited the summary tool's description.